**How to build out a Zoom Phone call queue through the API**

These steps use the Call Queues endpoints that the partner-built Zoom plugin lists in its Phone API reference. Paths are relative to `https://api.zoom.us/v2`, names in braces are placeholders, and the names in parentheses are operation IDs. Scopes are defined per operation, and the reference says to check the Zoom API Hub operation page for the exact scopes before implementing.

1. **Create the queue.** Send POST to `/phone/call_queues` (`createCallQueue`). A GET on the same path (`listCallQueues`) lists the queues.
2. **Inspect or adjust it.** On `/phone/call_queues/{callQueueId}`, use GET for details (`getACallQueue`) and PATCH for changes (`updateCallQueue`).
3. **Add members.** POST to `/phone/call_queues/{callQueueId}/members` (`addMembersToCallQueue`), then confirm with GET on that path (`listCallQueueMembers`).
4. **Assign numbers.** POST to `/phone/call_queues/{callQueueId}/phone_numbers` (`assignPhoneToCallQueue`).
5. **Add a policy subsetting.** POST to `/phone/call_queues/{callQueueId}/policies/{policyType}` (`addCQPolicySubSetting`). PATCH on that path updates it (`updateCQPolicySubSetting`).

Each addition has a DELETE that reverses it:

```http
DELETE /phone/call_queues/{callQueueId}/members/{memberId}
DELETE /phone/call_queues/{callQueueId}/members
DELETE /phone/call_queues/{callQueueId}/phone_numbers/{phoneNumberId}
DELETE /phone/call_queues/{callQueueId}/phone_numbers
DELETE /phone/call_queues/{callQueueId}/policies/{policyType}
DELETE /phone/call_queues/{callQueueId}
```

In order, these unassign one member (`unassignMemberFromCallQueue`), unassign all members (`unassignAllMembers`), unassign one number (`unAssignPhoneNumCallQueue`), unassign all numbers (`unassignAPhoneNumCallQueue`), remove a policy setting (`removeCQPolicySubSetting`) and delete the queue itself (`deleteACallQueue`). The Call Queues tag, the group these endpoints belong to, has 17 operations in total.